# SDK Calls Versus App Code in Zoom's Form Completion Assistant

The quick start in the Form Completion Assistant guide, from the partner-built Zoom plugin in Anthropic's knowledge-work-plugins repository, mixes calls to the Zoom Cobrowse SDK with code that belongs to the application. Separating the two makes the sample easier to adapt.

| Concern | Zoom Cobrowse SDK side | Application side |
|---|---|---|
| Setup | `ZoomCobrowseSDK.init(settings, function({ success, session, error }) { ... })` | On success, saves `session` as `sessionRef` and registers handlers with `session.on(...)` |
| Starting | `sessionRef.start({ sdkToken: token })` | Obtains the token by POSTing to `/api/form-assistance-token` and tracks `form_help_requested` with form type and step |
| PIN | Emits `pincode_updated` with `payload.pincode` | Displays the PIN in a help widget so the customer can give it to the support agent |
| Agent arrives | Emits `agent_joined` | Shows a banner that the agent is helping and tracks `form_assistance_started` |
| Agent leaves | Emits `agent_left` | Shows a banner that the agent has left and tracks `form_assistance_ended` |

The token request runs when the customer clicks the help button. The path is the example's own server endpoint, and the body looks like this:

```javascript
body: JSON.stringify({
  role: 1,
  formType: "loan_application",
  currentStep: currentStep,
  userId: getOrCreateUserId()
})
```

The two sets of event names are easy to confuse. `pincode_updated`, `agent_joined` and `agent_left` are session events that the page listens for. The names beginning with `form_` are analytics events that the page sends through `trackEvent`, a function the app defines. The fourth analytics event, `form_completed`, is tied to no SDK event: it fires on form submission and reports a `hadAssistance` flag along with the step count.